# Troubleshooting Claude Code agent teams: missing teams and missing rows

These entries assume that agent teams, an experimental Claude Code feature, are enabled. Teammates are the independent Claude Code instances that a lead session coordinates, and the agent panel is the list below the lead's prompt input.

**The panel shows agents, but no team formed.**
Claude sometimes uses subagents, which report their results to the main agent, in place of a team. Both kinds of agent appear in the same panel, so a populated panel doesn't confirm a team. Ask again, and request an agent team explicitly.

**No teammates appear in a `-p` run or an Agent SDK session.**
This is expected. Spawning teammates requires an interactive session. In non-interactive mode Claude doesn't spawn them, and any subagent it names runs as an ordinary subagent regardless of the agent teams setting. Use an interactive session for work that needs a team.

**A teammate's row vanished.**
The teammate is still running and can still be addressed. Idle rows hide 30 seconds after every agent in the panel has gone idle, and a row returns on that teammate's next turn. As long as any teammate or subagent is working, idle rows stay visible, so you can select one to read its transcript or send more work.

**Some idle teammates were replaced by a count.**
With more than three teammates idle at once, the rows after the first three merge into one row that counts them. Five idle teammates produce `2 idle agents`. Select that row and press Enter to expand it, and press Esc to collapse it again. Working teammates and the one you are viewing always keep their own rows.